**Troubleshooting Anthropic's orchestration mode example (Claude API)**

The example is a single file in which a main agent, running `claude-opus-5-6` at `xhigh` effort in the Python version, delegates subtasks to parallel subagents through a Workflow tool.

**The run ends after one turn, or handles only two subtasks.** Look for the `DOC_TEST_MODE` environment variable. When set, it drops `MAX_MAIN_TURNS` and `MAX_SUBAGENT_TURNS` to 1 and `MAX_TOTAL_SUBTASKS` to 2, so that an automated docs harness can validate the file without the full orchestration. Unset it to restore the normal values of 30, 15 and 200.

**Many subtasks were queued but only ten are active.** This is intended. `MAX_TOTAL_SUBTASKS` governs how many subtasks one Workflow call may queue, whereas `MAX_CONCURRENT = 10` governs how many subagents run at the same moment. Separating the two allows a large plan that is not launched all together.

**The PHP version shows no parallelism.** The PHP port executes sequentially, and `MAX_CONCURRENT` has no effect there.

**A command or request runs out of time.** The Python constants are `BASH_TIMEOUT_SECONDS = 60` and `REQUEST_TIMEOUT_SECONDS = 600`. The bash tool is the Anthropic-defined `bash_20250124`, and it runs locally. A related bound on tool output is `TOOL_RESULT_MAX_CHARS = 8000`.

**Subagent results are prose in an adapted version.** Verify that subagents still have the `report_findings` tool, which the example supplies so that results return as structured JSON.

**Fan-out sizing or verification needs adjusting.** Edit the Workflow tool's description. It is the home of the opt-in rule, the standing consent for when the mode is on, the granularity guidance, and the quality patterns, namely a verification wave, a completeness critic, and multiphase sequencing.